`mcp_servers` holds the first half of an MCP connector setup in Claude's Messages API (beta): the URL and authentication of each remote Model Context Protocol (MCP) server. The second half is an `mcp_toolset` entry in the `tools` array, which decides which of the server's tools are enabled and how they are configured. Each request carries both halves, as in these arguments for the Python SDK's `client.beta.messages.create`:

```python
mcp_servers=[
    {
        "type": "url",
        "url": "https://example-server.modelcontextprotocol.io/sse",
        "name": "example-mcp",
        "authorization_token": "YOUR_TOKEN",
    }
],
tools=[{"type": "mcp_toolset", "mcp_server_name": "example-mcp"}],
```